**Switching models mid-thread in Claude Tag**

*Command to change the model in one Slack thread?*

There's no fixed syntax to memorize. In Claude Tag (Claude in Slack, on Team and Enterprise plans), post in the thread and say which model you want in your own words:

```text
@Claude switch to Claude Opus 5.5 for the rest of this thread.
```

The model has to be one your organization makes available. The request affects only the thread you post it in, so other threads in the channel don't change. If your goal is for new threads in the channel to begin on a different model, a thread-level switch won't do that; set a default model for the channel instead.